**Q: My understanding was that Claude's earlier thinking falls out of the context window as soon as I send the next request. Does that happen between tool calls on the Claude API?**

No. Within a tool loop, thinking from earlier requests of the same assistant turn remains in the context, and this is true on every model. A user message that holds tool results continues the turn and doesn't start a new one.

Claude is carrying on with the same response, so it needs the reasoning that led to the tool call. When you return a tool result, send the assistant message whole, with each `thinking` and `redacted_thinking` block in its original order. The retained thinking is billed as input, so include it when you estimate what a loop costs.